In a language-learning app, students choose foreign news articles for Claude to open and explain. The developer is moving from the oldest version of the page-reading tool to a newer one and wants the release notes to list every difference.

One difference for Claude Platform's web fetch tool concerns zero data retention (ZDR). Versions `web_fetch_20260209`, `web_fetch_20260309` and `web_fetch_20260318` use dynamic filtering, in which Claude writes and runs code to filter fetched content before it reaches the context window. Dynamic filtering is available with Claude 4.6 and later models and Claude Mythos Preview. Because of it, `web_fetch_20260209` and later versions are not eligible for Legacy ZDR or EFS ZDR by default.

To turn dynamic filtering off, set `allowed_callers` on the tool:

```json
{"type": "web_fetch_20260309", "name": "web_fetch", "allowed_callers": ["direct"]}
```

The tool's overall ZDR status is "Eligible", with restrictions applying to Covered Models.